**Q: Planning to feed 150K-token transcripts to Claude Haiku 5.5. Will they fit, and what rate do I pay?**

They fit easily. Claude Haiku 5.5 has a 1M-token context window and can write up to 128K output tokens. The rate depends on the size of the prompt, with the line drawn at 100K tokens:

| Prompt size | Input / output price per MTok (million tokens) |
|---|---|
| 100K tokens or fewer | $0.10 / $0.50 |
| Above 100K tokens | $0.50 / $2.50 |

A 150K-token transcript lands in the second row, so budget at $0.50 / $2.50 per MTok, five times the lower rates. A prompt of exactly 100K tokens still qualifies for $0.10 / $0.50.